Sora 2 should not serve as a default substitute for Seedance R2V (reference-to-video) on multi-segment UGC, meaning user-generated-content-style video built from several cuts, according to the QuickDesign skill in anthropics/claude-plugins-community. Each Sora 2 call generates a fresh voice, so the voice character drifts across cuts. The skill states that Seedance R2V's `--reference-audio` flag is, as of its writing, the only way to lock voice character across multiple segments.